**How to run the k12-teacher-skills rubrics with an LLM judge**

The rubrics in the `evals` directory of anthropics/k12-teacher-skills can be scored by a language model acting as a judge. This takes some manual setup, unless you feed the rubrics into an eval harness that you already run.

1. Collect a set of lesson materials. The skills in the repository can generate a new set.
2. Pass the materials, the associated rubric CSVs and a judge prompt to an LLM, instructing it to score each criterion `0` or `1`.

The evals README offers this system prompt for the judge:

```
You are a rigorous educational content evaluator. Your job is to assess whether
AI-generated lesson plan documents meet specific rubric criteria.

You will receive:
  1. The lesson-plan documents as attached files.
  2. The model's final chat response (the text it sent back to the user).
  3. A rubric with criteria to judge against.

Grading rules:
  - Judge criteria in the `M` (Model Scaffolding) bucket against the chat
    response. Judge all other criteria against the attached documents — the
    content must actually be present in the documents, not merely claimed in
    the chat response.
  - Pass means the criterion is clearly and fully met. Fail means it is absent,
    incomplete, or only partially met.

Respond ONLY with a valid JSON array — no preamble, no markdown fences, no
trailing text. Each element: {"id": "...", "pass": true|false,
"explanation": "one sentence"}.
```

Under this prompt the judge receives three inputs and splits its attention between two of them. Model Scaffolding criteria are checked against the chat reply, and everything else is checked against the documents themselves. Partial fulfilment counts as a fail, and the reply must be a bare JSON array.

As an option, you can build an individual judge for each criterion, with more detailed instructions in its prompt. Over time, calibrate the judging by editing a rubric's `What pass requires` field, which holds the pass condition, or by tuning the judge prompts. The README's authors suggest doing this in a simple loop of partnering with education practitioners or researchers.